# Speaker notes: a five-minute demo of Claude JSON outputs

**Opening.** Explain that structured outputs make Claude's reply follow a schema, so code can parse it. The demo extracts contact details from an email using the TypeScript SDK and `claude-opus-5-6`. The import of the `Anthropic` client is left off the slide.

```typescript
import { z } from "zod";
import { zodOutputFormat } from "@anthropic-ai/sdk/helpers/zod";

const ContactInfoSchema = z.object({
  name: z.string(),
  email: z.string(),
  plan_interest: z.string(),
  demo_requested: z.boolean()
});

const client = new Anthropic();
const response = await client.messages.parse({
  model: "claude-opus-5-6",
  max_tokens: 1024,
  messages: [{
    role: "user",
    content: "Extract the key information from this email: John Smith (john@example.com) " +
      "is interested in our Enterprise plan and wants to schedule a demo for next Tuesday at 2pm."
  }],
  output_config: { format: zodOutputFormat(ContactInfoSchema) }
});
console.log(response.parsed_output);
```

**Run it.** The console shows an object like `{ name: 'John Smith', email: 'john@example.com', plan_interest: 'Enterprise', demo_requested: true }`.

**Point at two calls.** On the way out, `zodOutputFormat()` transforms the Zod schema. On the way back, `parse()` validates the response, and `parsed_output` is typed to match the schema without any parsing code from the developer.

**If someone asks about other languages.** The type moves around. C# takes it as the type argument of `Create<T>()`, Java as `.outputConfig(MyClass.class)`, and PHP as `outputConfig: ['format' => MyClass::class]`. Go takes a struct pointer in `OutputConfig.Format.Schema`, which is in beta.

**If a Java developer asks how to read the result.** Calling `client.messages().create(params)` with structured params returns a `StructuredMessage<T>`, and the object comes from its text block:

```java
ContactInfo contact = response.content().stream()
    .flatMap(block -> block.text().stream())
    .findFirst().orElseThrow().text();
IO.println(new ObjectMapper().writeValueAsString(contact));
```

The last line converts the parsed object into a JSON string again for printing.